**Q: We have a long policy document that one of our skills depends on. Using the single agent loop kit's skill template, where does something that size go?**

Put it in a separate file inside the skill's folder and link to it from the "Reference" section. The skill template in Anthropic's anthropics/single-agent-loop-kit repository reserves that section for links to long material such as policies, tables and specs. Keeping the material in its own file means it is read only when needed. The template's example path suits a policy document:

```markdown
## Reference

Link files in this folder for long material (policies, tables, specs), so they are only
read when needed: `reference/policy.md`.
```